For years an attorney handled employment disputes, and now most of her work is corporate deals. The answers she gave when she set up her skill-finding tool no longer describe her, and she wants to correct them. The Legal Builder Hub plugin in Anthropic's claude-for-legal repository offers two ways to update the practice profile, the file that holds details such as her practice type, industry and watched registries.

She can edit the file directly at `~/.claude/plugins/config/claude-for-legal/legal-builder-hub/CLAUDE.md`. She can also re-run the cold-start interview, the first-run questionnaire about practice type, industry, team size and tooling comfort:

```
/legal-builder-hub:cold-start-interview --redo
```

Either route matters because the hub re-reads the profile on every `/legal-builder-hub:registry-browser` and `/legal-builder-hub:related-skills-surfacer` run, so the update shapes later recommendations.